The `async_tools` field appears in every Claude Managed Agents session response and shows whether the agent can keep working while tool calls run. Check it when your code handles a session that it didn't create. One exception applies: a self-hosted Claude Managed Agents server leaves the field out, and reading it there throws an error in the Java, C# and PHP SDKs.